`report.html`, as produced by the Claude API skill's lite builder `build-report-lite.mjs`, is one static page describing a Claude app eval. It holds a summary for each variant (`baseline`, `v1` and so on), a sortable per-case table with the primary metric per variant, split, tags and prompt, and a link to each trace file. Transcripts are not inlined and there are no charts. Every metric's score, side-channel columns, click-through transcripts with rendered tool calls and attachments, per-round diffs and trend charts come only from the full `build-report.mjs`.